Each row in a chess-annotation eval should link to its trace, so the developer builds the path from the case id. A colleague asks what happens when an id reads `../../notes.txt` or a `ref` value holds a web address.

In Claude's eval and hillclimb workflow, a path taken from the data, such as an id or a `ref`, is itself data. A custom page's script may read, inline or link that path only if it is a regular file that resolves inside the flow directory, the run's folder at `.claude/hillclimb/<flow>/`. Four forms are rejected:

- a symlink
- a path with `..`
- an absolute path
- a URL

The check applies to plain links as much as to files that get opened or embedded. Both of the colleague's examples fail it, so the script neither reads nor links them.